**Q: I keep my work and personal Google accounts logged in together. Claude opens in my Google Doc, but it can't read or change anything, and every action fails. Are those related?**

Most likely, yes. When Claude for Google Workspace, the beta sidebar for Google Docs, Sheets, and Slides, can't read or change your file, or every action fails, the usual cause is a browser signed in to more than one Google account.

Open the file in a browser window that is signed in to only one Google account. A separate Chrome profile is one way to get such a window. Use the account that Claude was installed for. Once the file is open there, reopen Claude from the Extensions menu and send your request again.